At a game studio whose Claude access runs through Google Cloud (Anthropic managed), Roberto Kang is asked to confirm which model an alias points to. He knows the direct `api.anthropic.com` command but not the Google Cloud address or how to authenticate there.

The beta Get a Model endpoint is reachable on `claude.googleapis.com`, with the project and workspace in the path, and it authenticates with an access token from `gcloud`:

```bash
curl https://claude.googleapis.com/v1/projects/$ANTHROPIC_GOOGLE_CLOUD_PROJECT/locations/global/workspaces/$ANTHROPIC_GOOGLE_CLOUD_WORKSPACE_ID/invoke/v1/models/$MODEL_ID \
    -H 'anthropic-version: 2026-10-21' \
    -H "Authorization: Bearer $(gcloud auth application-default print-access-token)"
```

The location segment is `global`, and the usual `/v1/models/$MODEL_ID` path follows `invoke`. Roberto sets the project and workspace variables, puts the alias in `MODEL_ID`, and reads the resolved model ID from the response's `id` field.